Tool restrictions set by a custom agent can drop away when a Claude Code session is resumed. This happens if the session was started with `--agent` or the `agent` setting and the named agent can't be found at resume time. Claude Code doesn't block the resume; it continues with the default toolset and default system prompt in place of the agent's. To flag the change, it prints a warning saying the session was running that agent, such as `code-reviewer`, "which is no longer available".